Asking a business owner for "a QB export" tends to bring back half of what a monthly close needs, followed by a second request. No single QuickBooks file holds both the Profit & Loss report and the Transaction Detail by Account report, so each has to be named and exported separately. For that reason, month-end-prep, a skill in Anthropic's Small Business plugin, tells Claude to request both reports when the QuickBooks connector is missing.